`api_key_id` is the single path parameter of the Claude API's Enable API Key endpoint, which turns a disabled API key back on. It is a string that holds the ID of the API key, and it fills the placeholder in `POST /v1/organizations/api_keys/{api_key_id}/enable`. The endpoint also accepts a header named `anthropic-version`, whose value is a string and which is optional.